Henrike administers the identity server behind a company's engineering wiki. Its metadata lists `private_key_jwt` but not `"none"`, and she wants to know whether Claude can still identify itself when connecting to the wiki's remote MCP server.

Claude's usual Client ID Metadata Document (CIMD) client is a public client, which is why Claude normally needs `"none"` in `token_endpoint_auth_methods_supported`. When the metadata lists `private_key_jwt`, Claude can instead present a second metadata document, whose URL ends in `/confidential_client`, and authenticate with a signed client assertion.

How far this goes depends on the kind of sign-in. On Enterprise Managed Auth exchanges, which connect an organization's users without a consent screen, Claude can do it even when `"none"` isn't listed. On other sign-ins it does so only for some servers. Henrike therefore shouldn't count on it for ordinary user sign-ins, where Claude normally falls back to Dynamic Client Registration.